**Q: Won't detailed instructions just micromanage Claude? I figured it was better to stay out of its way.**

Being specific isn't micromanaging the model. Its purpose is to set up the conditions for success. Like any tool, Claude works better when a prompt gives clear instructions about two things: what you want and how to get there. Quality guidelines cover the first by listing attributes of the output, such as "keep under 1,000 words". Process steps cover the second by giving Claude steps to follow, such as brainstorming three options and then picking one. A prompt with neither leaves choices like a story's length, number of characters and tone to Claude's interpretation.